# Decision Guide: Does the Candid Connector Fit Your Question for Claude?

The Candid connector (in beta, for paid Claude plans) gives Claude two main kinds of material: records of organizations and Candid's expert knowledge base. The shape of your question indicates which one you will be drawing on.

**You want to find particular nonprofits or foundations.** This is organization search. It accepts a name, a mission, a location, a work area, a transparency seal, or leadership demographics (women, BIPOC, LGBTQ+, people with disabilities). "Environmental organizations in California with BIPOC leadership" is a request of this kind. The records behind it come from IRS filings, official registrations and direct input, and they are updated regularly.

**You want to learn about the field.** This is knowledge search, which reaches research reports, training materials, blog posts and curated daily news. It suits a trend question about climate philanthropy, or a beginner asking "I'm new to grant writing. What are best practices?" The knowledge base and the news feed receive continuous updates.

**Your targets are in the United States.** The fit is strong. IRS-registered 501(c)(3) organizations and US grantmaking foundations are where Candid's coverage is most complete.

**Your targets are elsewhere.** Coverage is strongest for US-registered nonprofits, so an organization may be harder to locate. When a search misses, an EIN, an alternate name or acronym, or broader terms can help.

**You want information that is not public.** The connector accesses publicly available nonprofit information only, so it is not the tool for that. On your side of the exchange, no personal user data is shared with Candid, and your search queries are used only to retrieve relevant results.